**Handover note for the next operator: sandbox file copying on our Kubernetes cluster**

You are taking over a self-hosted Claude Managed Agents deployment whose Files API, a preview feature, already has a file store. File copying moves a session's attached files into its sandbox and the agent's outputs back out. On Kubernetes it is a separate switch, and two environments still need it.

Begin with the sandbox images. Every one of them, our custom images included, must be built with the scripts and the `ant` version that ship in the release's archive. If copying is on and an image is older than that, new sandbox pods can't run a single session.

Then work from the top directory of the archive for the release that is running:

1. Set `$REGISTRY`, `$TAG` and `$PLATFORM` as for the other images.
2. Build and push the image of the container that does the copying:
   ```bash
   docker buildx build --platform "$PLATFORM" -f kubernetes/filesync/Dockerfile -t "$REGISTRY/cma-filesync:$TAG" --push .
   ```
3. In the sandbox values file of each environment, set `sandbox.files.enabled` to `true`. Give `sandbox.workspace.size` room for a session's attached files, its outputs and its working directory.
4. Upgrade the sandbox chart once per environment, substituting that environment's Helm release name, namespace, values files and `--set` options:
   ```bash
   helm upgrade cma kubernetes/chart --namespace cma -f cma-values.yaml --wait
   ```

Expect each sandbox pod's limits to grow by 0.5 CPU and 128 MiB of memory, because the copying container runs in every pod.

Two things remain true afterwards. A session that had its sandbox before the change gets no copying, so tell client teams to start new sessions. And `cma-filesync` is a recurring job: rebuild it from the new archive at every upgrade, or sandbox pods won't start.